**Q: How do I start the merchant MCP server from anthropics/commerce-agents, and what can I configure?**

Run the script directly:

```bash
python merchant-agent/managed-agents/merchant-mcp-server/merchant_mcp_server.py
```

The merchant-mcp-server, which a hosted merchant agent on Managed Agents calls, then listens at `127.0.0.1:8201/mcp`. Configuration comes from these environment variables:

- `MERCHANT_MCP_HOST`
- `MERCHANT_MCP_PORT`
- `MERCHANT_MCP_MERCHANT_ID`
- `MERCHANT_MCP_OPERATOR`
- `MERCHANT_MCP_SESSION_ID`
- `MERCHANT_MCP_MEMORY_FILE`

By default it serves the retail example's mock merchant. If you change the host, note that the server refuses anything other than loopback unless you also set `MERCHANT_MCP_UNSAFE_ALLOW_NO_AUTH=1`, which states that your authenticating gateway is in front of it.